After a round of calls with farmers, Adaeze realizes that offline mode matters more to users of her crop-tracking app than the dashboard ranked first in her plan. She needs to reorder the list and show her team what moved.

Reprioritizing is one of the operations of the roadmap-update skill in Anthropic's Product Management plugin. The skill tells Claude to ask what changed: new information, a strategy shift, a resource change or customer feedback. Adaeze's case is customer feedback. Claude is then to apply a prioritization framework if helpful, with RICE, MoSCoW, ICE and value-vs-effort named as choices. RICE, for instance, is calculated as (Reach x Impact x Confidence) / Effort, and MoSCoW sorts items into Must have, Should have, Could have and Won't have. Finally, the skill has Claude show a before/after comparison, which Adaeze can bring to her team.